Hannah, a research assistant in a university lab, installed the gcloud CLI an hour ago so she can call Claude from Python through the lab's Google Cloud project. The setup asks her to sign in to Google twice, and she is tempted to skip one as a duplicate.

With Claude Models on Google Cloud (Anthropic managed), the two sign-ins do different jobs. The first is the gcloud CLI's own login, done with either of these commands:

```bash
gcloud auth login
gcloud init
```

The IAM command that grants her account `roles/claude.user` on the project needs that login. The second is Application Default Credentials (ADC), a separate sign-in from which the SDK client gets its Google access token:

```bash
gcloud auth application-default login
```

Hannah does the CLI login first, grants the role, and then signs in with ADC.